**Multishot prompting and XML tags**

Multishot prompting and structuring a prompt with XML tags are two prompt engineering techniques for Claude. Prompt engineering is the set of best practices for writing and improving prompts, so both techniques apply while a prompt is being written or revised. They are examples from a larger toolkit, which holds many other approaches aimed at helping Claude understand a request and the response expected.